**`ttl` on the request-level `cache_control` field**

The `ttl` value controls how long a Claude API prompt cache entry lives. For the breakpoint that automatic caching places (automatic caching is enabled by a top-level `cache_control` field), the default TTL is 5 minutes. Passing `ttl: "1h"` in that field selects the 1-hour TTL. Whichever lifetime applies, the automatic breakpoint takes up one of the 4 breakpoint slots that a request has.

```json
"cache_control": {"type": "ephemeral", "ttl": "1h"}
```